**Wrapping `xdotool` or a VNC client for Claude in Python**

If you already have code that controls a desktop, the beta computer toolset in the Claude Python SDK needs a subclass around it. Accept that control object as `display` plus `**options`, and call `super().__init__(**options)`. At shutdown, run `super().close()` before closing the display, which prevents the desktop from closing under an active call. Imports are split over two modules: the base class, call context, and result types in one, input types in the other.

```python
from anthropic.tools.computer import (
    BetaAbstractComputerToolset20260801,
    BetaScreenshotResult,
    BetaToolsetCallContext,
)
from anthropic.types.beta import BetaComputerKeyInput
```

The subclass itself is declared as `class MyDesktop(BetaAbstractComputerToolset20260801)`.